Leilani writes a slow validation step that runs whenever her Claude Code agent is about to use a tool. She would like that step to quit early if the run is aborted, and she noticed that her callback's third argument might carry such a signal.

That argument is `HookContext`, the context information that the Python Agent SDK passes to hook callbacks, which are functions the SDK calls at events such as `PreToolUse`. It is a `TypedDict` with a single field:

```python
class HookContext(TypedDict):
    signal: Any | None  # Future: abort signal support
```

The `signal` field is typed `Any | None` and is marked as being for future abort signal support, so Leilani should not build her early exit on it. Her callback still accepts `context` as its third parameter, because the `HookCallback` type includes it.